# Support reply: "I raised concurrency and my calls still queue up"

**The ticket.** A developer serves a `self_hosted` environment in Claude Managed Agents (beta, header `managed-agents-2026-04-01`) with the Python SDK. Calls still run in sequence, and calls to `write` get no answer from the worker.

```python
worker = EnvironmentWorker(
    client,
    environment_id=environment_id,
    environment_key=environment_key,
    tools=lambda env: [beta_bash_tool(env), get_order_status],
    max_concurrent_calls=4,
)
```

**The reply.** You have two separate issues.

On the queueing: `max_concurrent_calls` (TypeScript `maxConcurrentCalls`, Go `MaxConcurrentCalls`) caps how many of a session's tool calls run at the same time. Its default is 1, which runs everything one call after another. Raising it to 4 lets calls from *different* session threads overlap. Within a single thread, calls continue one at a time, so a session whose calls all come from one thread shows no change. Removing the cap with `None` (TypeScript `null`, Go `-1`) lifts the number, and the per-thread rule is separate from that number.

A session with async tools is the exception. There, the only calls held to one at a time are calls to the same built-in tool, with `write` and `edit` treated as one tool.

Before you keep a value above 1, confirm that `get_order_status` is safe to call concurrently, because calls can now overlap.

On the unanswered calls: `tools` (Go `ToolsFunc`) is a factory that receives the session's `AgentToolContext` and returns the tool list. Left unset, it yields the standard agent toolset. Your factory returns exactly two tools, bash and `get_order_status`, and the worker answers no other tool. List everything that the agent can call.